A weather-data vendor joined early when Claude could first reach private servers, and its Kubernetes settings date from that period. Following a break-in, the engineer plans to copy those settings over, swap a few lines and redeploy.

That plan fails for a specific reason. The vendor's compromised MCP tunnel in Claude Enterprise carried the banner "This is a beta tunnel," and its `values.yaml` belongs to chart 2, the Helm chart of the research preview. Chart 3 refuses both the values and the images of chart 2.

The engineer therefore starts the replacement tunnel from a new `values.yaml` and follows the Helm setup with new tokens and a new certificate authority (CA). Keeping the Helm values and updating them is an option only when the old tunnel's banner didn't carry that message.